How does Anthropic come to trust tokens that GitHub signs? A developer automating a hiking-trail conditions bot expects to download GitHub's signing keys and paste them somewhere.

That step isn't needed. In the Anthropic Terraform provider for the Claude API, GitHub's OIDC issuer is declared with a name and a URL, and its signing keys come from OIDC discovery:

```hcl
resource "anthropic_federation_issuer" "github" {
  name       = "github-actions"
  issuer_url = "https://token.actions.githubusercontent.com"
}
```

Before applying, the developer checks whether the organization has an issuer for GitHub Actions already. If so, a second one should not be created. The developer imports the existing issuer into Terraform and sets `name` to the name it currently has. When that issuer backs a federation rule with the `org:admin` scope, any later change to it is made in the Claude Console.